# Troubleshooting: an MCP server isn't connected in `claude mcp list`

In Claude Code, `claude mcp list` prints a status beside each configured Model Context Protocol (MCP) server. Find the status you see below.

**`✘ Failed to connect`**

The failure detail is appended to the status line. It consists of the HTTP status or error code, plus any error text the server sent back. To see it for one server, run:

```bash
claude mcp get notion
```

The detail appears on an `Issue:` line, and the server's detail view in `/mcp` shows the same server-reported text in its `Issue:` row. Credential-like text is redacted, and the expanded server URL is never included because it can carry secrets.

**`✘ Connection error`**

Nothing follows this status. Claude Code leaves the detail out on purpose, since the exception text it would print can embed the expanded server URL.

**`not configured`**

The remote server's configuration has an empty `url`, so Claude Code makes no connection attempt. The same label shows in `/mcp` and the `/plugin` manager, and the `/mcp` detail view reads `No URL configured for this server`. Plugins can ship such an entry as a placeholder for a connector you configure later, so it isn't reported as an error or a setup issue. Fill in the entry's `url` to connect.

**`⏸ Pending approval` even though the repository approves the server**

The server comes from the project's `.mcp.json`, and the folder isn't trusted yet. In an untrusted folder, `claude mcp list` and `claude mcp get` ignore `enableAllProjectMcpServers` and `enabledMcpjsonServers` committed to `.claude/settings.json`, so the server is not connected or health-checked. Run `claude` in the folder and accept the workspace trust dialog.